**Turning token usage into dollars on the Claude API**

Anthropic computed the cost of its August 19, 2026 triage runs from the responses' usage fields at Claude Sonnet 5's list prices, with cache writes at $2.50 USD and cache reads at $0.20 USD per million tokens. The method works because Claude models are priced by the token. Those two figures belong to that model and that measurement, and cache read prices vary between models. Up-to-date rates for the entire Claude lineup are kept on the Pricing page, platform.claude.com/docs/en/about-claude/pricing.